Anthropic's Compliance API for Claude exists so that an organization can monitor, audit, and meet compliance requirements using tools of its own. It does this by letting those tools programmatically pull activity feed events, chat data, and file content from all of the organization's Claude deployments. Availability covers Enterprise plan organizations as well as Claude Platform customers in Claude chats.